# Lab: footnotes for a reading app with Claude web fetch (Python SDK)

Goal: summarize an article and trace each claim to the passage it came from.

## Step 1: request citations

Web search always has citations on. Web fetch is different: its citations are optional and off until you enable them.

```python
client = anthropic.Anthropic()

response = client.messages.create(
    model="claude-opus-5-6",
    max_tokens=4096,
    messages=[
        {
            "role": "user",
            "content": "Summarize https://example.com/article",
        }
    ],
    tools=[
        {
            "type": "web_fetch_20250910",
            "name": "web_fetch",
            "citations": {"enabled": True},
        }
    ],
)
print(response)
```

## Step 2: find the fetched document

In the printed output, locate the `server_tool_use` block named `web_fetch`, whose `input` holds the `url`. The `web_fetch_tool_result` block after it repeats that block's `id` in `tool_use_id`. Inside, a `web_fetch_result` gives the `url`, the `retrieved_at` time and a `document` block. For a text page, the document has a `title` and a `source` of type `text` with `media_type` `text/plain`.

## Step 3: build the footnotes

Text blocks in the answer can carry a `citations` array. For a text document, each entry has type `char_location`. Use `cited_text` for the quotation and `document_title` for the label. `document_index`, `start_char_index` and `end_char_index` identify the document and the position of the passage.

## Step 4: decide how to display them

An app that shows the API output directly to end users should include citations to the original source. If the app changes the output first, for instance by reprocessing it or blending it with your own material, display citations as appropriate after consulting your legal team.